A university teaching assistant is preparing a Terraform demo for a cloud computing class. He wants the lookup of Claude models to return only a handful of entries so that the output fits on one slide. In the Anthropic Terraform provider, the `anthropic_models` data source has an optional argument for this: `max_items`, a Number that sets the maximum number of items to fetch.

```hcl
data "anthropic_models" "demo" {
  max_items = 3
}
```

With this block, the read-only `items` list holds at most three models. If `max_items` is left unset, all items are fetched. The value 0 does the same thing, so writing `max_items = 0` brings back every item rather than none. When the class later needs the complete list, he can delete the line or set it to 0.